**Comparison: Scripted Paths, Claude Code, and the Claude Agent SDK in Outtake's Build**

Anthropic's July 2026 article on the cybersecurity company Outtake contrasts two ways of keeping agents on track. Early builders scripted behavior in advance with hardcoded, deterministic, step-by-step paths. The article says such elaborate workflows are now being replaced by a harness, meaning a supportive environment of memory, tools, skills, and guardrails. Outtake's Recon Agent, an autonomous investigator that can read, write, and run code and can interact with malicious login pages to see where stolen credentials go, was built on three successive foundations.

**Traditional agent frameworks** came first and were used to progressively automate investigations. The team quickly saw that a simple investigator was not enough, since the agent also had to build tools on the fly and engage with malicious domains.

**Claude Code** served for prototyping. Jack Hayford, engineering lead for Outtake's agent platform, said "The agent needed coding muscle and capability," and called Claude Code "a strong initial harness." Here the team settled its core design principle: constrain the agent tightly at the orchestration level ("always do X, Y, Z when investigating a domain") and leave it free to improvise when judgment is required.

**The Claude Agent SDK** served for production. "We really liked the patterns that Claude Code had introduced, but we needed additional access to the lower level primitives, which we weren't trying to build ourselves," Hayford said. The SDK gave tighter control over memory, context, and file system. The team did not have to reinvent the agent loop or session handling, and reusing Claude Code skills and patterns kept its velocity intact.